**Q: My Zoom device login keeps throwing `authorization_pending`, so I assume something is misconfigured and I should abort. Correct?**

No, that error is expected. During polling in Zoom's Device Authorization Flow, `authorization_pending` means the user hasn't authorized the app yet, so the device keeps polling at the current interval. The Zoom plugin's example catches the failed token request, reads the code from `error.response?.data?.error`, and schedules the next attempt with `setTimeout`:

```javascript
const errorCode = error.response?.data?.error;

if (errorCode === 'authorization_pending') {
  // User hasn't authorized yet, keep polling
  setTimeout(poll, currentInterval);
}
```

In this snippet, `poll` is the function that POSTs to `https://zoom.us/oauth/token`, and `currentInterval` is the wait in milliseconds, left unchanged for this error.